**Q: Claude Code popped up "Managed settings require approval" after my org sign-in. What happens if I say no, and why didn't my coworker see it in VS Code?**

In an interactive terminal session, Claude Code asks you to approve some of the settings from your organization's Enterprise Admin Console before using them. Examples are the gateway's address and the provider's base URL. To approve, select **Yes, I trust these settings**. If you decline, Claude Code exits, and it asks you again the next time it starts.

Your coworker didn't see the prompt because only interactive terminal sessions show it. The VS Code extension and `claude -p` don't ask for approval, and they use the organization's settings immediately.